**Q: Where does the agents list in the Anthropic Terraform provider show the approval setting for web fetching?**

The `anthropic_beta_agents` data source of the Anthropic Terraform provider (`anthropics/anthropic`) exposes it as the `web_fetch` tool's permission policy for tool execution. The schema path is:

```
items.tools.agent_toolset_20260401.configs.web_fetch.permission_policy
```

That object has three read-only attributes: `always_allow`, `always_ask` and `auto`. The schema lists no nested fields for any of the three, so it documents nothing further beneath `permission_policy.always_allow`, `permission_policy.always_ask` or `permission_policy.auto`. The provider is in public beta, and its README warns that breaking changes may require configuration updates.